**Q: Am I right that the comment helper in the anthropics/skills docx skill can take a Word file as it is, without my unzipping it first?**

Yes. Besides working on an unpacked directory, `scripts/comment.py` accepts a `.docx` file directly. You give it the input file, then the comment text, and the `-o` option names the output file. The skill's example reads `contract.docx` and produces `annotated.docx`:

```bash
python scripts/comment.py contract.docx "This cap is too low" -o annotated.docx
```

The skill recommends this `.docx`-direct mode when `word/document.xml` is not also being edited. If you plan to edit that file, for instance to place the markers that make the comment visible, it prefers running the script on an already-unpacked directory, which saves one unzip/rezip cycle.